**Q: The Claude Code installer throws `dyld` errors on my older macOS. A coworker says installing through Homebrew gets around it. True?**

It isn't. Homebrew and other alternative install methods download the same Claude Code binary, so errors such as `dyld: Symbol not found` or `dyld: cannot load` will come back.

Claude Code requires macOS 13.0 or later. To see what you're running, open the Apple menu and choose About This Mac. If the version shown is earlier than 13.0, the fix is to update macOS. A `Symbol not found` error that mentions `libicucore`, or a message that a load command is unknown, tells you that the operating system is too old for the binary.